To catch common Zoom WebSockets failures quickly, before any deep debugging begins, the partner-built Zoom plugin for Claude supplies a short checklist. Agent skills use `SKILL.md` as their standard entrypoint, and this checklist does not claim that role: by its own description it is a recommended operational convention rather than a file that a skill must have. Found in the anthropics/knowledge-work-plugins repository on GitHub at `partner-built/zoom-plugin/skills/websockets/RUNBOOK.md`, it is titled "WebSockets 5-Minute Preflight Runbook".